**Q: New to Claude here. Where can I see which skills I have, and how do I stop Claude from using one?**

Go to Customize > Skills, which lists all of your skills. You'll find Anthropic skills, which are created, tested, and maintained by Anthropic, along with any custom skills you've uploaded. The list also shows when each skill was enabled or uploaded and gives a brief description of what it does.

Each skill has a switch next to it that toggles it on or off. A disabled skill isn't available to Claude, so turning the switch off is how you keep Claude from using it.